`analytics-toolkit` is the Analytics Toolkit within Atlan's Analytics Agent plugin. It holds the shared commands for a job's state, questions, sources, metrics and chips. The skill is used when another Analytics Agent skill says to run one of those commands. It is not meant for handling a request on its own.